A ski resort's snow-report bot, written in Go, has two fields in a Claude API request that must be present in the JSON with no value. One is an optional string and the other is a nested object. The developer has been patching the marshaled bytes with string replacement.

The Anthropic Go SDK sends an explicit JSON `null` through one of two helpers, and the field's type decides which. `param.Null[T]()` is for a `param.Opt[T]` field, the wrapper used for most optional primitives. `param.NullStruct[T]()` is for a field that holds a struct of type `T`. A single function, `param.IsNull`, checks the result of either. On an illustrative request `p`:

```go
p.Name = param.Null[string]()       // optional string becomes null
p.Point = param.NullStruct[Point]() // struct becomes null

param.IsNull(p.Name)  // true
param.IsNull(p.Point) // true
```